# Worked example: listing one user's projects in one organization

An administrator wants the projects for a single user, using Claude's Compliance API. The List projects endpoint, `GET /v1/compliance/apps/projects`, filters by ID, so the IDs come first.

`GET /v1/compliance/organizations` enumerates organization IDs, and the administrator picks `org_abc123`, whose UUID is `abc12345-6789-0abc-def0-123456789abc`. The `organization_ids[]` filter accepts either form. Next, `GET /v1/compliance/organizations/{org_uuid}/users` enumerates user IDs, which yields `user_xyz456` for the `user_ids[]` filter.

```bash
curl -G https://api.anthropic.com/v1/compliance/apps/projects \
    -H 'anthropic-version: 2026-10-21' \
    -H "Authorization: Bearer $ANTHROPIC_COMPLIANCE_API_KEY" \
    --data-urlencode 'organization_ids[]=org_abc123' \
    --data-urlencode 'user_ids[]=user_xyz456'
```

The request sends the `anthropic-version` header and carries the key as a bearer token. The endpoint also lists an optional `x-api-key` header.

An abridged project from `data` looks like this:

```json
{
  "id": "claude_proj_abc123",
  "name": "Q4 Product Planning",
  "is_private": true,
  "organization_id": "org_abc123",
  "organization_uuid": "abc12345-6789-0abc-def0-123456789abc",
  "href": "https://claude.ai/project/abcdef01-2345-6789-abcd-ef0123456789"
}
```

The remaining project fields are `created_at`, `updated_at`, `deleted_at`, `is_coordinated` and `user`. The `href` value opens the project in claude.ai, though it can be null. Two fields name the organization, and `organization_id`, the tagged ID, is deprecated, while `organization_uuid` is not.

The `claude_proj_` prefix on this `id` should not be read as a type marker. IDs are opaque, `chan_` is another prefix in use, and identifiers are compared as whole strings. The project's kind comes from `is_coordinated`, which is true for remote sessions and false for chats.